Setting pager thresholds for a ski-resort conditions assistant, an engineer needs real numbers for the case where Anthropic can no longer write to the company's Amazon S3 bucket. The bucket holds Sealed Safety Data as customer-owned storage for Enterprise Frontier Safeguards (EFS), which is in beta. Three clocks matter:

| Time | What applies |
| --- | --- |
| More than about 1 hour of failed writes | Tell your Anthropic account team at once. |
| Up to 24 hours | Grace period: requests keep working. Afterward, Anthropic might refuse requests to the workspace. |
| About 72 hours after the data was sent | On Claude Platform, Anthropic deletes whatever it hasn't recovered. |

The 72-hour figure isn't safe to assume on Claude Platform on AWS, where the time can be shorter. There, the engineer should contact the account team as soon as a failure is noticed.